Claude Desktop v1.37937.0 (2026-08-25) improved the reliability of SSH sessions in Code, and two of its improvements concerned authentication. It fixed connections that failed when the configured identity file was a public key, an arrangement common with 1Password setups. It also allowed a reconnect to ask for a password or a one-time code when one is needed.